**Polling and running sessions happen in the same process for us, yet work items fail with `the work item carried no sessions token`. There's no handoff to break, so what gives?**

That log line from a self-hosted Managed Agents worker (beta) means that the work item's per-session `secret` did not reach the worker. Go surfaces it as the `ErrSessionMemoryNoToken` error. There are two causes: your code did not forward the secret, or memory stores on self-hosted sandboxes are not enabled for your organization. The usual fix is to forward the work item's `secret` (`Secret` in Go and C#). A worker that polls and runs sessions in one process and still logs the message, as yours does, is the case for contacting support.